**Sign-in that hops through a second host on a Claude apps gateway**

A corporate SSO interceptor, hub-spoke Okta, or Azure AD federated to ADFS sends the authorization request through more than one host. Chrome checks the `form-action` directive of a page's `Content-Security-Policy` against each hop of that redirect chain. On its own, the Claude apps gateway's `/device` page permits just `'self'` and the origin of the `authorization_endpoint` found in OpenID Connect discovery. All further origins that the request might pass through must be named in `gateway.yaml` under `oidc.form_action_origins`.